Four hundred test files at a ticket-scanning startup still use a retired testing library. A single agent working through them one after another is slow, and the engineer in charge has started scripting her own launcher to fan the files out and gather the results.

Multiagent orchestration in Claude Managed Agents lets the session's agent do the dividing. It can hand work to other agents, either as subagents or in workflows, and it can consult an advisor model along the way.

For a job this wide, dynamic workflows are the closest fit. A dynamic workflow is a program that the agent itself writes to run many agents in the background and combine their results. The agent could write one that spreads the test files across many agents and merges their reports into a single migration summary, which takes the place of the home-made launcher.